Anthropic's grow-pipeline skill (small-business plugin) opens with a market-research step, a scan of public sources on the owner's competitors and market, before any prospect list is built. Claude is instructed not to skip that step to reach the list faster. The skill's stated reason is that the market read is what makes the reason attached to each prospect row specific instead of generic.